Priyanka is a QA engineer, and she has been checking her company's MCP (Model Context Protocol) server by hand: she asks it for its instruction folders, reads a few files and notes the results in a spreadsheet. She wants tests that trace back to the written proposal. Her server implements the MCP Skills Extension from SEP-2640 (created 2026-04-23), which exposes each file of an Agent Skill as a resource, conventionally under the `skill://` scheme. SEP-2640 points to conformance tests in pull request conformance#330 of the `modelcontextprotocol/conformance` repository. They contain both client scenarios and server scenarios, and they come with a SEP traceability file called `sep-2640.yaml`. Priyanka should begin with the server scenarios, while the team that builds her company's client application can use the client scenarios from the same pull request.